**Identifying the AWS caller behind a flagged message**

For a Safety Case on Claude Platform on AWS, a message read in the beta Safety Cases API offers two values for the sender, with different origins. One is the IAM principal's ARN, signed by AWS, in `provider.signed_principal`. The other is the caller's identifier in `subject`; should it be the ARN of a role session, the session name within it may be one that the caller chose. Both fields belong to the message's `actor`, whose type on AWS is `federated_actor`.